Whether media is a file or a live feed decides where Claude sends a request in the Zoom plugin. Live meeting media that involves no file-based upload or batch job belongs to the `rtms` skill, while transcribing uploaded or stored media starts with the reference skill for Zoom AI Services Scribe. Two other skills can be added to the chain: `rest-api` for an inventory of Zoom REST API paths under AI Services, and, optionally, `webhooks` for signature patterns or generic HMAC receiver hardening. These instructions come from the plugin's `scribe` skill.